Less manual work and fewer switches between tools are the two gains that one Claude marketplace listing promises to people selling on more than one channel. By the listing's account, those sellers get more done across their selling channels. The claim belongs to the entry for the plugin AfterShip Channels for TikTok Shop.